The ai-readiness skill, titled Portfolio AI Readiness, is part of the private-equity plugin in Anthropic's financial-services GitHub repository. It scans a fund's portfolio companies for AI opportunities and stacks them into one ranked action list. Its rule for that ranking is "Rank by dollars, not excitement." The skill illustrates the rule with a comparison: a boring accounts payable (AP) automation that saves $400k at a company with $40m in revenue beats a flashy customer-facing chatbot every time. Claude is therefore told to order opportunities by their financial effect and not by how impressive they look.